# Memo to Product: Why We Won't Label Runs "Successful" Automatically

You proposed a green "Successful" badge for every invoice-audit run that finishes. The audits use Claude Managed Agents (beta): the agent writes a workflow, a program that spreads the invoices over many agents, each working in its own session thread. The events don't support that badge, for three reasons.

**"Completed" means that the program finished running.** The `result` `{"type": "completed"}` on `workflow_run.status_ended` makes no claim that the work passed. A run can report it although work on some threads failed, or although a thread couldn't be created.

**A thread failure ends the run only if the workflow allows it.** When a thread fails or can't be created and the workflow lets that end the run, the result is an `error` of type `program_error`. The same type covers a failure in the workflow's code and a broken workflow rule other than a limit. A workflow that handles the failure can still end `completed`, so the absence of `program_error` doesn't clear a run.

**Phase ends aren't verdicts.** A phase is a named stage of the run. `workflow_run.phase_ended` fires when the workflow leaves a phase, and also when the run's end closes one that was still open. All started phases end before `workflow_run.status_ended`, finished or not.

**What we'll build.** The badge will read "Finished." To find failed work, we'll read the events of each of the run's threads and show what failed. Run events and the threads' status events reach us on the session's event stream (the primary thread's stream), where `session_thread_id` names each thread. Listing the session's events also returns the run events. We can't drive the badge from a webhook, because run events don't trigger any.